**Why does the text of the thinking-signature 400 vary between Claude API requests?**

*Two logs, same error, different lengths. One has extra sentences at the end. Different bugs?*

They are the same error. On models such as Claude Sonnet 5.6, the history-editing check returns a 400 saying a thinking block "is bound to a different conversation" when the system prompt, tool list or an earlier message changed since the block was produced. Two sentences can follow the core message. One names the beta header and appears when your request didn't send that header; the `block_binding` setting the error suggests requires the beta `thinking-binding-controls-2026-08-01`. The other identifies the first message that changed, which points you at the edit. That second sentence is optional, so error handling shouldn't depend on it being there.